Before committing a sprint to it, Adaeze, a backend lead, wants to know how much code it takes to keep her agent's conversations in the team's database.

The Claude Agent SDK feature for this is `SessionStore`, an interface for mirroring session transcripts to your own backend. It has six methods, and only two are required: `append`, which writes transcript entries during a query, and `load`, which reads them back for resume. The four optional ones are `listSessions`, `listSessionSummaries`, `delete`, and `listSubkeys`. Python names them `list_sessions`, `list_session_summaries`, `delete`, and `list_subkeys`, and a Python adapter may omit them or raise `NotImplementedError`.

The types `SessionStore`, `SessionKey`, `SessionStoreEntry`, and `SessionSummaryEntry` are exported from `@anthropic-ai/claude-agent-sdk` in TypeScript and from `claude_agent_sdk` in Python:

```python
from claude_agent_sdk import (
    SessionKey,
    SessionStore,
    SessionStoreEntry,
    SessionSummaryEntry,
)
```